A business analyst at a shipping firm has a written account of how orders pass between his company and a carrier. His client wants it drawn in a formal process notation, and an ordinary flowchart won't be accepted.

The Lucid plugin for Claude includes `lucid-diagram-bpmn`, a skill that creates and edits Lucid diagrams in the BPMN 2.0 notation. It covers four diagram types: process, collaboration, choreography and conversation. It works from descriptions or from existing models.

One condition matters here. The skill is meant for when the user explicitly requests BPMN or invokes the skill, so the analyst should name the notation. He can give Claude his written account and ask for a BPMN 2.0 collaboration diagram, or invoke `lucid-diagram-bpmn` directly. If the client later sends an existing model, the skill can work from that as well.